The `agent` field of a session thread, as shown in the example response of Get Session Thread (Claude API, Managed Agents beta), describes the agent attached to that thread. It holds an `id` starting with `agent_`, plus `name`, `description`, `system`, `model`, `execution_identity`, `mcp_servers`, `skills`, `tools`, `type` and `version`. The nested `model` object has `id`, `effort`, `inference_geo` and `speed`:

```json
"model": {
  "id": "claude-opus-5-5",
  "effort": {
    "type": "low"
  },
  "inference_geo": "inference_geo",
  "speed": "standard"
}
```